**Q: Full list of keys under `sandbox` in Claude Code's settings.json?**

The `sandbox` object, which configures isolation of the Bash commands Claude runs, takes these 13 keys:

- `enabled`
- `failIfUnavailable`
- `autoAllowBashIfSandboxed`
- `excludedCommands`
- `allowUnsandboxedCommands`
- `enableWeakerNestedSandbox`
- `enableWeakerNetworkIsolation`
- `allowAppleEvents`
- `allowNestedUserNamespaces`
- `bwrapPath`
- `socatPath`
- `ignoreViolations`
- `ripgrep`

It also holds three nested objects: `filesystem`, `network`, and `credentials`. Start with `enabled`, which switches the sandbox on and defaults to `false`. Then use the three nested objects to narrow or widen what sandboxed commands can reach. Claude Code's sandbox runs on macOS, Linux, and WSL2.